Temporary regressions in scopes or permissions can affect downloads of Zoom Phone recordings, so a fallback retry path is worth keeping. Redirects are the other thing to plan for: handle them, and carry the auth headers through where they are needed. Both recommendations come from "Forum-Derived Top Questions (Phone)", the Developer Forum checklist that ships with the partner-built Zoom plugin for Claude in anthropics/knowledge-work-plugins.